**We've run Claude Code Review for a while, and I'd like to know how serious the issues it reports are, day by day. Does anything track that?**

The **Code Review findings** section does. It's on the Code Review analytics dashboard at claude.ai/analytics/code-review, which covers your whole organization. The section shows a daily count of findings, split by severity level, for the time range you select.

Those counts are taken from reviews that Claude posted during that range. To read them against review volume, compare them with **PRs reviewed by Code Review** on the same dashboard, which gives the daily count of pull requests reviewed over the selected time range.